# How to inspect one subagent in a Managed Agents session (Python)

The session stream of a Claude Managed Agents multiagent session is the primary thread. It follows the coordinator agent and condenses subagent activity into status transitions and cross-thread messages, rather than showing each tool call that a subagent makes. To watch one subagent closely, use the endpoints for its thread, which is its own isolated event stream. The SDK adds the `managed-agents-2026-04-01` beta header to these calls automatically.

**1. Find the thread.** `GET /v1/sessions/{sid}/threads` lists the session's threads, and `GET /v1/sessions/{sid}/threads/{tid}` returns a single one.

```python
threads = client.beta.sessions.threads.list(session_id)
thread = client.beta.sessions.threads.retrieve(thread_id, session_id=session_id)
```

**2. List its events** with `GET /v1/sessions/{sid}/threads/{tid}/events`.

```python
events = client.beta.sessions.threads.events.list(thread_id, session_id=session_id)
```

**3. Stream its events** with `GET /v1/sessions/{sid}/threads/{tid}/stream`. End the loop at `session.thread_status_idle`, then examine the event's `stop_reason` as you would on the session-level `session.status_idle` event. An idle thread may be awaiting input, or it may be paused at the session's budget with `budget_reached`.

```python
for event in client.beta.sessions.threads.events.stream(thread_id, session_id=session_id):
    if event.type == "session.thread_status_idle":
        print(event.stop_reason)
        break
```

**4. Archive the thread** when it is no longer needed, with `POST /v1/sessions/{sid}/threads/{tid}/archive`.

```python
client.beta.sessions.threads.archive(thread_id, session_id=session_id)
```

Note the argument pattern: `list` on threads takes the session ID positionally, while every call aimed at one thread takes the thread ID first and the session ID as the keyword `session_id`.